**Confirming that a spend limit was deleted**

An HTTP 200 status with a JSON body whose `type` is `"spend_limit_deleted"` is how the Claude API confirms the removal of a spend limit. The body names the removed limit in `spend_limit_id` and also carries the deprecated `id` field. This object, shown here with placeholder IDs, is the success response of Delete Spend Limit, the beta organization endpoint `DELETE /v1/organizations/spend_limits/{spend_limit_id}`:

```json
{"id": "id", "spend_limit_id": "spend_limit_id", "type": "spend_limit_deleted"}
```